**Two admins update the same Claude Tag Bundle back to back. Which change sticks? Also, why does one of our Bundles give a 400 on update?**

The later of the two updates wins. That rule holds for three endpoints in the beta Claude Tag API: Update Bundle (name, description and instructions), Update Bundle Plugins, and Update Bundle Repositories.

```
POST /v1/organizations/claude_tag/bundles/{bundle_id}
POST /v1/organizations/claude_tag/bundles/{bundle_id}/plugins
POST /v1/organizations/claude_tag/bundles/{bundle_id}/repositories
```

As for the 400, one cause to check is where the Bundle is managed. Some Bundles are managed in claude.ai, and an update of one through any of these three endpoints returns 400.